When a skill needs code that the agent actually executes, such as an extraction program, the Agent Skills format has a recommended place for it. Python, Bash and JavaScript are frequent choices for this code, but each agent implementation determines which languages it supports. The conventional home for such runnable files is the `scripts/` directory, which a skill may include or leave out, since only `SKILL.md` is required.